**`updatedInput` and `updated_input` in the Claude Agent SDK**

`updatedInput` (TypeScript) and `updated_input` (Python) name the field of an allow result that carries a tool's input. The allow result comes from `canUseTool`, the callback that answers Claude's tool approval requests. If the callback places a modified input in this field, the tool runs with that modified version. Without a modification, the tool runs with the input Claude requested. The field was not always safe to leave out: before v2.1.207, Claude Code rejected an allow result that omitted `updatedInput` and denied the call with a validation error.